Each evening a car wash chain's Go program writes the day's sales summary to `report.pdf`. Managers ask Claude about it over the following day, and after that nobody needs it. The developer wants one routine that sends the PDF with a one-day lifetime and logs the outcome.

A Files API upload with `ExpiresInSeconds` fits. Using Claude API Go SDK 1.65.0 or later and no beta header:

```go
report, err := os.Open("report.pdf")
if err != nil {
    log.Fatal(err)
}
defer report.Close()

temporary, err := client.Files.Upload(ctx, anthropic.FileUploadParams{
    File:             anthropic.File(report, "report.pdf", "application/pdf"),
    ExpiresInSeconds: anthropic.Int(86400),
})
if err != nil {
    log.Fatal(err)
}
fmt.Println(temporary.ID, temporary.ExpiresAt)
```

`temporary.ID` is the `file_id` for later messages, and `temporary.ExpiresAt` tells when the file expires. The 86400 seconds count from upload and can't be changed. Messages that reference the file after expiry fail, and expiry doesn't guarantee deletion.